A meeting passcode supplied to the Zoom Meeting SDK has to sit under the right key name on the Web Client View. While collecting a developer's inputs, the Zoom plugin's "Meeting SDK Triage Intake (What to Ask First)" includes a check specific to that view: did the code use the expected spelling? The Zoom plugin is a partner-built plugin for Claude, and the key name its intake checks for is:

```
passWord
```